**Q: Do I need an SLA-style number before I start tuning a Claude app's latency? Nobody here has given me one.**

No target is required. The default when optimizing a Claude application is to measure the typical wait, meaning the median (p50, where half the requests are faster and half slower), with no numeric target attached. That default changes in three situations: slow outliers are the complaint, there is a deadline, or someone has named a specific target. For instance, if users report that occasional requests drag, a higher percentile such as p90 (the slowest 1 in 10) becomes relevant. The `/claude-api latency-optimize` workflow states the median and no target as an assumption, and you can give it a numeric target in a free-text answer.